An investment proposal, an allocation recommendation, a fee quote and a performance projection all come separately, once the full proposal for a prospect is built. The summary titled "[Prospect Name] — What We Reviewed" is none of those four things and only confirms what was received and reviewed. This limit is stated in the closing note of the prospect summary template, a file in the prospect-intake skill of Claude for Financial Advisors, the plugin from Anthropic.